A brewery's production planner runs on a Claude agent that sometimes needs the head brewer's sign-off. She is often out on the cellar floor, and while the app waits for her, the screen shows nothing more from the agent.

The cause is the basic event loop for Claude Managed Agents (beta, under `client.Beta`) in the C# SDK. An `await foreach` over `stream.Enumerate()` answers one tool call at a time, so a slow approval or a slow tool holds up every event behind it. Such work belongs in its own task, which lets the loop keep reading the session's stream:

```csharp
List<Task> pending = [];
await foreach (var e in stream.Enumerate())
{
    string? permission = e.EvaluatedPermission?.Raw();
    if (e.Value is BetaManagedAgentsAgentToolUseEvent call && permission == "ask")
        pending.Add(Task.Run(() => Confirm(call.ID, Approve(call.Name, call.Input))));
    // other event types are handled here
}
```

`Approve` is the app's function that asks a person, and `Confirm` sends a `BetaManagedAgentsUserToolConfirmationEventParams`. When nobody is watching the run, `Approve` should deny.